**System design interview: latency trade-offs in a Claude support chatbot**

**Prompt given to the candidate.** A retailer's support chatbot, built on the Claude API, covers an incredibly varied set of tasks and often writes long answers. Customers say it feels slow. How would you design it?

**A strong answer handles task variety first.** Extreme variety is the condition under which a separate intent classifier is worth considering. The classifier examines the customer's initial query and routes it. The candidate should sketch a decision tree in which queries pass through the classifier and land in specialized conversations, each equipped with its own tools and system prompts.

**It then names the cost.** Classification requires an additional call to Claude, and that call can increase latency. A candidate who proposes routing for a chatbot that already feels slow, without mentioning this, has missed the tension in the question.

**It turns to streaming for the long answers.** With streaming, the reply reaches the customer progressively, so nobody waits for the entire response to be generated before reading. The candidate should be precise that the gain is in perceived response time, with better engagement and satisfaction as the possible result.

**Follow-up question.** Must the retailer avoid more advanced models because their base latency is higher? Not necessarily. Since progressive display softens the effect of longer processing, streaming in some cases makes such models usable. An answer of "always" or "never" overstates the point.